**Q: I've got my Zoom frames converted to RGB and a GTK drawing area ready. What does the Cairo part look like, and how do I get the picture to fit the widget?**

The draw handler in the GTK with Cairo example of the Zoom plugin's Video SDK Linux guide builds a surface from the RGB buffer with `cairo_image_surface_create_for_data`, using `CAIRO_FORMAT_RGB24` and a stride from `cairo_format_stride_for_width`. It scales to the widget's allocated size with `cairo_scale`, paints, and destroys the surface.

```cpp
cairo_surface_t* surface = cairo_image_surface_create_for_data(
    rgb_buffer_,
    CAIRO_FORMAT_RGB24,
    width_, height_,
    cairo_format_stride_for_width(CAIRO_FORMAT_RGB24, width_)
);

int widget_width = gtk_widget_get_allocated_width(widget);
int widget_height = gtk_widget_get_allocated_height(widget);

cairo_scale(cr, 
           (double)widget_width / width_,
           (double)widget_height / height_);

cairo_set_source_surface(cr, surface, 0, 0);
cairo_paint(cr);

cairo_surface_destroy(surface);
```

`width_` and `height_` hold the latest frame's dimensions.